**What should I put in a prompt that asks Claude to come up with test cases for another prompt?**

The Claude Academy course "Claude with Amazon Bedrock" uses a generation prompt with four parts. It describes the tasks wanted, limits their scope, shows an example of the output format, and states how many objects to produce. For its AWS coding example, the Python string reads:

```python
prompt = """
Generate 3 AWS-related tasks that require Python, JSON, or Regex solutions.

Focus on tasks that can be solved by writing a single Python function, 
a single JSON object, or tasks that do not require writing much code.

Example output:
[
    {
        "task": "Description of task"
    },
    ...additional
]

Please generate 3 objects.
"""
```

The "Focus on" sentence keeps tasks small, the sample array shows Claude the `"task"` key to use, and the count of 3 appears at both the start and the end.